# Sorting latency levers before testing them

An agent built on the Claude API has many settings that affect speed, and testing every combination would exceed a reasonable budget. The Claude Cookbook's latency optimization guide (published November 2, 2026) handled this by narrowing the field first. Its example agent served two products for a company called Acme: a phone line, judged on p90 time to first token (TTFT, the wait before any response appears), and a chat agent, judged on p50 time to last token (TTLT, the wait for the whole response).

Each lever went into one of three groups. Clear wins helped latency and cost without any tradeoff. Ruled-out levers did not fit the product's shape, degraded latency, or pushed accuracy below the quality bar. The remainder needed testing. The clear wins became the new baseline, and only the third group entered a multivariate test.

Four entries counted as clear wins: prompt caching; streaming with UI during thinking; a turn cap, last-call message and timeout; and structured answers, which go through an answer tool with fixed fields. On this agent's eval, prompt caching cut cost by 85% with no impact on latency or accuracy.

Five levers had sped things up alone, but their interaction was unknown:

| Lever | Open question |
|---|---|
| Prefetch | Shorter task time on the baseline, slower first token |
| Bigger pages | Shorter task time, measured only on the baseline |
| Model | Smaller models wrote faster but sometimes wrote more |
| Effort | Lower effort was faster, and the accuracy cost varied by model |
| Fast mode | Much faster on Opus 5.5, at twice the price |

Some candidates were trimmed even within this group. Opus 5.5 entered the final test only with fast mode, because at standard speed it was too slow for either the phone line or the chat agent.